`ANTHROPIC_ENVIRONMENT_KEY` is the key generated in the Console for a Claude Managed Agents self-hosted environment, and it gives access to every session in that environment. For this reason it must not be passed into a per-session container. The orchestrator uses it to poll the work queue, while the worker inside each container runs on the per-session secret alone, delivered as `ANTHROPIC_WORK_SECRET` from `work.secret`. Secret-only operation needs `ant` CLI 1.32.0, Python SDK 1.5.0, TypeScript SDK 0.125.0, Go SDK 1.72.0 or later.